**Q: I've maintained enough GraphQL clients to know hard-coded queries go stale. What is the TRES invoice matching skill supposed to do when a query stops fitting the schema?**

It is supposed to consult the schema. The `tres-invoice-bill-matching` skill in the TRES Finance plugin for Claude Code notes that field names, enum values and argument shapes can drift. When a query or mutation errors with "unknown field" or "invalid enum", the skill tells Claude to call one of these and adjust, and not to guess:

```
introspect(<TypeName>)
build_query(<operationName>)
```

The first takes a type name and the second an operation name. The skill adds that the operations it marks "verify at runtime" are the ones most likely to need this treatment.